# Decision guide: where does this item go in the spec?

Anthropic's write-spec skill, in the product-management plugin, gives Claude two vocabularies for ranking requirements in a product requirements document (PRD): the P0, P1 and P2 tiers, and the MoSCoW framework. These questions help place a proposed item.

**Can the feature ship without it?** If it cannot, the item is Must-Have (P0), part of the minimum viable version. MoSCoW's Must have describes requirements that are non-negotiable because the feature is not viable without them. Before accepting the label, push back with "Would we really not ship without this?" The skill recommends ruthlessness here, since a short must-have list means faster shipping and learning, and "If everything is P0, nothing is P0."

**Does the core use case work without it, while it still improves the experience significantly?** Then it is Nice-to-Have (P1), a tier that often becomes fast follow-ups after launch. MoSCoW distinguishes Should have items, which are important, high-priority fast follows not critical for launch, from Could have items, which are desirable if time permits and can be cut without delaying delivery.

**Is it out of scope for now?** Future Considerations (P2) are excluded from v1 but documented so that accidental architectural decisions do not make them hard later. MoSCoW's Won't have (this time) marks work as explicitly out of scope, with a possible return in future versions.

**Is it really an unanswered question?** It belongs under Open Questions, tagged with its owner (engineering, design, legal, data or stakeholder) and marked as blocking, to be answered before starting, or non-blocking, to be resolved during implementation.